A manufacturing engineer wants to experiment with new ways of slicing plant output data, but he dislikes leaving clutter behind. He asks whether the things he makes with Claude's help can also be removed the same way.

His plant uses Qlik Cloud, and the Qlik listing in the Claude Marketplace connects Claude to it through Qlik MCP. Its tools include create-and-delete pairs for five kinds of item:

- Dimensions: `qlik_create_dimension` and `qlik_delete_dimension`
- Measures: `qlik_create_measure` and `qlik_delete_measure`
- Data products: `qlik_create_data_product` and `qlik_delete_data_product`
- Automations: `qlik_create_automation` and `qlik_delete_automation`
- Bookmarks: `qlik_create_bookmark` and `qlik_delete_bookmark`

For each of these five, a creation tool has a matching deletion tool, so a trial measure made with `qlik_create_measure` has `qlik_delete_measure` as its counterpart. The Qlik MCP tools also include `qlik_create_data_object`.